A developer who wanted Claude to work with a spreadsheet in .xlsx format, a slide deck in .pptx, a .docx document, or a PDF had a prebuilt option as of October 16, 2025. The Agent Skills beta released that day included ready-made Skills, meaning dynamically loaded folders of instructions, scripts, and resources, for Excel, PowerPoint, Word, and PDF files. Using them required enabling the code execution tool. They were known as Anthropic-managed Skills.